Claude Code once included a tool that wrote drafts of feedback reports, leaving the review and the sending to you. That tool was taken out on December 7, 2026, so Claude no longer drafts reports through it. Its name was `SendFeedback`, and any mention of it as a working Claude Code tool describes the period before the removal date.